**`token_lifetime_seconds` on a federation rule**

`token_lifetime_seconds` sets how long access tokens minted by a Claude API federation rule (beta) last. It accepts 60 to 86400 and defaults to 3600, which is one hour. The value is subject to a cap based on the time left on the assertion, the external JWT being exchanged:

```
max(60, min(token_lifetime_seconds, 2 × remaining assertion validity))
```

With the default setting and an assertion that has 300 seconds remaining, the cap is 600 seconds.